**Doesn't `SendChatMsgTo` in the Zoom Windows Meeting SDK just return a bool for sent or not sent?**

It does not return a bool. `IMeetingChatController::SendChatMsgTo(IChatMsgInfo*)` returns an `SDKError`. The chat example in the Zoom plugin, a partner-built plugin in Anthropic's knowledge-work-plugins GitHub repository, compares the result with `SDKERR_SUCCESS` and treats a match as meaning the message was sent. In its function for messaging everyone, any other value is printed as a failure together with the error value. `msgInfo` below is the message returned by the builder's `Build()` call.

```cpp
SDKError err = g_chatController->SendChatMsgTo(msgInfo);
if (err == SDKERR_SUCCESS) {
    std::cout << "Message sent successfully" << std::endl;
} else {
    std::cerr << "Failed to send message: " << err << std::endl;
}
```